Opening a new session after mapping a network drive does not necessarily give the agent's shell commands access to it. In Claude Desktop on third-party (3P) on Windows, a drive mapped while the sandbox VM is running remains limited to file tools until the next sandbox restart, and the same sandbox can keep running from one session to the next. In the meantime, scripts and builds need the files copied to a local folder.